Each reply from a sports-league fixture bot is two sentences long, yet the usage log shows far more output tokens than two sentences could hold. The developer suspects a counting bug.

On the Claude API, output tokens include all of Claude's thinking, the reasoning it does before answering. The response itself shows only a summary of that thinking, or nothing at all, so the count can exceed the visible text. One field reports the share that went to thinking:

```text
usage.output_tokens_details.thinking_tokens
```

Logging it beside the output total accounts for the gap. It also helps with a related debugging question: did Claude think on this request? To find out, look for `thinking` blocks in the response's `content` and read `thinking_tokens`.